`--check-integrations` is a flag of the `cold-start-interview` skill in the `regulatory-legal` plugin (anthropics/claude-for-legal). When it is given, the skill tells Claude to skip the interview and re-run only the Part 0 `What's connected?` check. Claude is then to rewrite the `## Available integrations` table in `~/.claude/plugins/config/claude-for-legal/regulatory-legal/CLAUDE.md`.

```
/regulatory-legal:cold-start-interview --check-integrations
```